# Briefing: Searching for Funding with Maryland Community Compass

**Subject.** Find Funding is the part of Maryland Community Compass that covers money for development projects in Maryland.

**Coverage.** Thousands of programs are aggregated from more than 100 sources. They come from federal government, state government, and philanthropy, and they span four kinds of support: grants, loans, tax credits, and technical assistance. The platform's Claude marketplace listing describes the collection as "One of the most comprehensive databases of public and private funding in Maryland."

**Ways to search.** Find Funding provides full-text search, filters, and recommendations based on a profile. These features help a user assemble a capital stack, meaning the combination of funding sources behind a project.

**Access from Claude.** The platform runs an MCP server, the service through which Claude calls its tools. More than 20 tools are exposed, all of them read-only, and they let Claude answer questions about any Maryland address, parcel, or geography. Three relate to funding:

- `search_funding`
- `recommend_programs`
- `get_program_details`

**Conditions.** The server asks for no authentication. It does carry a network restriction: requests must come from a US-based network.

**Track record.** By the listing's account, Maryland Community Compass has helped guide millions of dollars in state funding since December 2025, and it has served tens of thousands of users over that period. Those figures describe the platform as a whole.